Tracing one family through old ship manifests takes a genealogy service's agent longer than expected, and the run stops at its spending cap. The developer's cleanup code treats every stop alike: it files the case as closed and starts a brand-new run if the customer pays for more research.

Claude Managed Agents offers a way to keep the existing session, its name for a single run. A session that hits its cap goes idle (`session.status_idle`) with the `stop_reason` `budget_reached`. The client leaves its event loop on seeing that value, as it does for any reason other than `requires_action`. This reason is not terminal, though, so the session can continue.

Only two actions resume it: changing the budget or removing the budget. The developer records the case as waiting for funds, then changes the budget once the customer pays. The amount is in cents, so "500" is $5.